**Timing when allowing browser sign-in in place of the broker**

Most of the work of allowing browser sign-in for Claude Code, in an organization whose sign-in flow is `broker`, can be done right away, but the final step has to wait. An organization that hasn't yet turned on sign-in from Claude Code in the Enterprise Admin Console leaves it until that sign-in gets turned on. One where the sign-in is already on takes it only after developers have been told. The step to hold back is named **Turn on both switches**.